**Counting the files: 40 cases, 2 reps, 3 rounds**

How much does `/claude-api hillclimb` write to disk? Take a Claude-powered summarizer with no earlier results directory, a 40-case eval split into 28 train and 12 test cases, and 2 reps (repetitions) per case. The loop runs a baseline and three rounds, rerunning the full set each time.

Because this is a fresh start, the default layout applies. Had a prior eval left its own results directory and file layout, the loop would have kept those instead.

**Folders and top-level files.** The root contains `_state.json`, `metrics.md` and `narrative.md`, along with `trajectory/`, `baseline/`, `v1/`, `v2/` and `v3/`. Holding this on disk preserves the history and lets work resume after an interruption.

**Result rows.** `results.jsonl` has a JSON object for every (case, rep) pair, so 40 × 2 gives 80 objects. The file appears in `baseline/` and in each round folder, four copies in all. `summary.json`, the per-variant header, also appears four times.

**Transcripts.** Each rep of each case produces `traces/<id>_rep<k>.json`. That is 80 files per run and 320 overall. Test cases get traces too, but the analyzer that proposes changes is given only train ones. Of a run's 80 traces, 56 are train and 24 are test.

**What each run must capture.** Whichever layout is used, every case needs its full transcript, `model`, `usage` and grade dict, and these have to originate in the same model call.

**What may vary.** The root can be `.claude/hillclimb/<flow-name>/` or another spot that fits the repository. File names and field names inside it cannot vary, since the report generator reads the tree directly.